Before a booking assistant goes live, the platform engineer at a hotel group wants it to reach only the company's own API. She also assumes that the same lockdown will stop it from browsing the web.

In Claude Managed Agents, an environment's `config.networking` is `unrestricted` by default, meaning full outbound access minus a safety blocklist. The alternative, `limited`, is recommended for production as least privilege. It permits only the `allowed_hosts` she lists, written as bare hostnames or `*.wildcard` entries with no scheme, plus two booleans, `allow_mcp_servers` and `allow_package_managers`, both false by default.

Her second assumption is wrong. Environment networking does not affect the `web_search` and `web_fetch` tools, because they run on Anthropic's servers rather than in the sandbox. She restricts those separately, with per-tool `allowed_domains` or `blocked_domains`.